An effort sweep means running your current Claude model at its different effort levels and comparing score with spend. On the Claude Platform it is the first step to take before adding a second model, because most workloads end there. If the sweep reveals a gap, the next step is still a single model: price the stronger model running alone at low effort.